**The `claude_code.safety_event` OpenTelemetry event**

`claude_code.safety_event` is an OpenTelemetry event that Claude Code 2.1.307 added on October 21, 2026. Claude Code emits it for each tool call that one of its controls stopped, prompted or sent back. Five kinds of control are covered: a permission rule, auto mode, a safety check, a hook and the sandbox. The event is produced once for each such tool call.